**Certificate copy as the apply step for added MCP tunnel hosts**

The certificate copy is what applies a corrected domain or ID on an added Docker Compose host of a Claude Enterprise MCP tunnel with a setup-issued server certificate. Before copying, fix the host's `.env` and, for a new ID, store a connect token. If that host alone is wrong, copy the first host's certificate to it only, without removing the stored domain or running setup. Otherwise, rerun setup and apply the change on the first host, correct each host added from it, and copy the new certificate to them. Research preview tunnels need release 3.0.0 or later.